The file from the **Connect storage** dialog is the reference for rebuilding IAM roles that you created with your own tooling for a customer-owned Amazon S3 bucket in Enterprise Frontier Safeguards (EFS, in beta). If Anthropic's access was removed, create the roles again with the same names, using the trust policies and permissions in that file. Contact your Anthropic account team if you didn't keep it.